WeInc, a connector for Claude, builds a website from a plain description. Its listing names restaurants, salons, plumbers, law firms, clinics, gyms, churches, schools, charities, consultants and shops, along with online stores, blogs, portfolios, landing pages, and wedding or event pages with RSVPs. Its example request is "Make a website for Rivera Plumbing in Austin, we do drain cleaning from $120, open Mon-Sat 7am-6pm". According to WeInc, a finished draft showing the services, prices and hours lands in the user's WeInc account in seconds.